A Hardware Buddy device, meaning hardware that connects to the Claude desktop app over Bluetooth LE, should advertise a name that starts with `Claude` over the Nordic UART Service. The app's device picker uses that prefix to filter to the device. For anyone with more than one device, the Hardware Buddy BLE Protocol suggests appending a few bytes of the Bluetooth MAC address to the name so that the devices can be told apart in the picker.